Music production software with about 300 menu commands is getting a chat assistant. The plan is to expose every command as its own tool, all with schema-conforming inputs, and to send the full set on each call to `claude-opus-5-6`.

Conforming inputs come from strict tool use, part of structured outputs on the Claude API, switched on with `strict: true`. One request can hold at most 256 such tools, so 300 won't fit; the assistant could send only the commands relevant to the current view. That cap is the sole explicit limit on schema complexity, though internal limits on compiled size apply as well, and some rules and limits differ on Claude 5.5 and earlier models.

The limits have a practical cause. The API compiles JSON schemas, more complex ones take longer to compile, and the limits guard against excessive compilation times.